**Is there one place where Anthropic keeps its help articles on legal and privacy matters? I keep finding them one at a time through search.**

Yes. The Claude Help Center at support.claude.com groups them in a collection called "Privacy and legal", which holds 23 articles. Among its topics are Anthropic's privacy practices, the certifications Anthropic has obtained, Business Associate Agreements (BAA) for commercial customers, and the Data Processing Addendum (DPA). It also gathers updates to Anthropic's terms and policies, along with articles on reporting content from Claude or raising an intellectual property concern. For a general starting point, open the article titled "Where can I learn more about Anthropic's Privacy practices?" in that collection.